A cleanup job at a podcast transcription service retires old workspaces using an API key. It stalls on one workspace, the one the team had connected to External Storage, and the developer suspects that connection is the cause.

That guess fits how the Admin API works in a Claude Console organization. Requests that change where data is stored are sensitive actions, and archiving a workspace with External Storage attached is one of them. The related calls, each following `https://api.anthropic.com/v1/organizations`, are:

```
POST /external_storage                                  # create
POST /external_storage/{external_storage_id}            # change
POST /external_storage/{external_storage_id}/activate   # activate
POST /workspaces/{workspace_id}/archive                 # when External Storage is attached
```

API keys are blocked from sensitive actions by default. The cleanup job, along with any script that creates, changes or activates External Storage, should send a short-lived access token with the `org:admin` scope.